**Idle timeout error with the non-streaming fallback disabled**

*Our developers run Claude Code with `CLAUDE_CODE_DISABLE_NONSTREAMING_FALLBACK` set to `1` behind a Claude apps gateway. Long thinking ends in `API Error: Stream idle timeout - no chunks received`, and I see no non-streaming retries. Is this a different problem from the usual long-thinking timeout?*

It's the same problem with a different symptom. Ordinarily Claude Code ends a stream that has carried only pings while Claude thinks, then re-sends the request without streaming. With that variable set to `1`, no requests without streaming are sent, and the turn ends with the error you quoted. The fix doesn't change: raise `CLAUDE_STREAM_IDLE_TIMEOUT_MS` in a gateway policy so that the stream stays open through your longest thinking pause.